**`--lock-to-account` and where a warm clone lives**

`--lock-to-account` pre-locks a Claude Code self-hosted runner to one user's account. It makes one of two homes for a pre-warmed clone possible: point `--base-dir` at a persistent volume on a pre-locked runner, and the disk only ever serves that account. A pre-locked runner never picks up Claude Tag channel sessions, so runners that serve those sessions can't use this option. The other home is the runner image, where a built-in clone lets each fresh container start warm with no disk reuse. Self-hosted environments run cloud sessions in your network and are in public beta on Team and Enterprise plans.